**Popcorn: making phone calls through Claude**

Popcorn is a plugin in the Claude marketplace, listed at claude.com/marketplace/plugins/popcorn-mcp. It connects a person's phone number to Claude so that calls can be made on that person's behalf. The listing states its purpose in one line: "Connect your phone number to Claude and make calls."

An outgoing call involves three parties, each with a distinct role. The user tells Claude whom to call and what they need from the call. A plan is then put to the user, who approves it. The call itself is made by the user's Popcorn Assistant, the assistant that places calls for the user, and it dials from either the user's own number or a secret line. When the call is done, the user receives a summary.

The listing says these calls are not limited to the user's own language or local hours. Popcorn can call in another language or in another timezone, and it can schedule multiple calls at once.

The Popcorn Assistant handles incoming calls as well. According to the listing, it screens spam and takes messages. Claude is where the user goes to find out what happened on those calls: the user can ask what a caller said, have Claude find a particular detail in a transcript, or catch up on the follow-ups from the week. The plugin therefore covers both directions of a phone line, with the user approving the plan for an outgoing call and asking Claude afterward about the calls that came in.